"We don't record token usage" is a workable answer at the start of a Claude API cost analysis. The analyst proceeds with what the request-building code reveals, such as the size of the system prompt, the tool schemas and the `max_tokens` setting. The gap itself becomes a recommendation: start logging `response.usage` on every request. Because that change leaves output quality untouched, it is classed as a free-win diff.